**Repository checkout in Claude Code cloud scheduled tasks**

A Claude Code cloud scheduled task (formerly a routine, in research preview) clones every repository you added to it on each run. Claude begins from a repository's default branch unless the task's prompt specifies otherwise. One exception applies to runs triggered by a GitHub pull request event: if the pull request belongs to the task's first repository, that repository starts from the pull request's head commit instead of the default branch.